**Asking for a bot token for a Claude Code channel**

A Telegram server in a Claude Code plugin can get the user's bot token by setting `"BOT_TOKEN": "${user_config.bot_token}"` in its `env` under `mcpServers`. The prompt for that value is declared per channel, in a `userConfig` block shaped like the manifest's top-level one. The entry names the server with the exact key used in `mcpServers`, and it lives in the `channels` array of `plugin.json`:

```json
"channels": [
  {
    "server": "telegram",
    "userConfig": {
      "bot_token": {
        "type": "string",
        "title": "Bot token",
        "description": "Telegram bot token",
        "sensitive": true
      }
    }
  }
]
```